At a freight-tracking startup, developers use Claude in the terminal, dispatchers use it in email and the browser, and a nightly summary runs on a timer. The platform engineer had assumed that bringing the company's own key would protect only the chat window.

Coverage under a customer-managed encryption key (CMEK) on Claude Enterprise is wider than that. Claude Code on the CLI is encrypted with the company's key, message content included. So are Cowork in Claude Desktop, Office agents such as Claude for Outlook, Claude in Chrome, and Claude Science, which is in beta.

If the nightly summary is a scheduled task in the unified Claude experience, which joins chat and Cowork, the key covers the task's name, its instructions and the content of each run. The engineer can mark the terminal, Outlook, browser and scheduled work as covered.